**Reviewing each built-in tool call after dropping SDK hooks**

Built-in tools in Claude Managed Agents (beta) run inside the session sandbox automatically, so an application that relied on the Claude Agent SDK's `PreToolUse` / `PostToolUse` hooks has to ask for a chance to review them. Delegating the decision to the server with the `auto` policy leaves a gap: calls judged safe execute without your client seeing them. If no call may skip your review, the per-tool setting to use is `permission_policy: always_ask`.